**At what point does a Claude API request get counted against the input token limit: when it starts or once it finishes?**

Counting begins at the start. For the input tokens per minute (ITPM) limit, the Claude API makes an estimate at the beginning of each request. During the request, it adjusts that estimate to reflect the actual number of input tokens used, so the opening figure is provisional.

Under the default ITPM limit, the tokens that matter are uncached ones: `input_tokens` and `cache_creation_input_tokens` count, and `cache_read_input_tokens` don't. The output tokens per minute (OTPM) limit is handled another way: it applies in real time to the tokens that the model generates.